**Finding an MCP server's event types, including dropped ones**

Before polling or streaming events, it helps to know which event types a server has. The experimental `mcpdo` client from the `@modelcontextprotocol/inspector` package can print all of them across every page, provided the server advertises the MCP Events extension and the connection uses the 2026-07-28 protocol or later. A type with an invalid `x-mcp-header` annotation is left out of the list but still appears, under `excluded`. The command that produces this output is `events/list`:

```bash
mcpdo @my-server events/list
```